Counting how many recommended security controls an organization has really implemented takes more than reading ratings from claude.ai Security posture. One rating is shared by controls whose value matches the recommendation, controls that a person has attested as `completed`, and controls that a person has attested as `accepted_risk`. The last group is still missing: someone stated that the control is absent and that the organization accepts the risk. While such an attestation is in effect on an automatic or manual control, the result reads `passed`.